**Q: My shell profile exports `MCP_CATALOG_PATH`. Must I unset it before testing a one-off server with the MCP Inspector CLI?**

There's no need. The `MCP_CATALOG_PATH` environment variable names the CLI's default catalog, a file of named Model Context Protocol servers, only when two conditions both hold: the run has no ad-hoc target (a server given directly on the command line), and it has no `--config` file.

Both of these therefore work normally in a shell that exports the variable:

```bash
# Ad-hoc target
mcp-inspector --cli node build/index.js --method tools/list

# Explicit config file
mcp-inspector --cli --config ./mcp.json --server myserver --method tools/list
```

The first run spawns the command you typed, and the second reads `myserver` from `./mcp.json`.